**Fetching a single Security posture control**

*Compliance API: what's the URL for just one Security posture control? And how do I page through the rest?*

Neither exists. Security posture results, the evaluated status of an organization's security controls, come from one call:

```
GET /v1/compliance/organizations/{organization_id}/security_posture
```

The endpoint has no subresources, so there is no path for an individual control and none for a summary. The response is not paginated either, which means the controls arrive together in a single response. If you only care about `sso_enabled`, fetch the results and pick that entry out of the `controls` array by its `id`. Each call reads exactly one organization, so covering several organizations takes one request for each of them.